An Organization Owner who wants single-cell RNA-seq quality control added for a Team or Enterprise organization in Claude.ai does it with an upload. After confirming in Organization settings that skills and code execution are both switched on, the owner goes to the organization's skills and plugins and uses the add button at the top. The file to upload there is the downloaded zip of the single-cell-rna-qc skill.